# Deadline calendar from the Claude Desktop v4.16336.0 release notes

The Claude Desktop release of 2026-11-03 announced several dated cutoffs. Entries marked 3P apply to third-party deployments, in which the app runs on an organization's own provider setup.

**October 30, 2026.** Fast mode for Claude Opus 4.8 became deprecated.

**November 10, 2026, 12:00 PM PT (3P, breaking).** At launches after this time, an unset `desktopHome` was set to read as `standard`, and a configured `chatSessionRetentionDays` did not exempt a device. New conversations that are Cowork tasks are deleted according to `coworkSessionRetentionDays` and not `chatSessionRetentionDays`, so administrators were told to set both.

**November 30, 2026.** Removal date for fast mode on Opus 4.8. From then on, a fast mode request on that model returns an error, with no fallback to standard Opus 4.8.

**December 17, 2026, 12:00 PM PT (3P).** Two deprecations were scheduled to take effect:

- The app stops reading `coworkTabEnabled`, `chatTabEnabled` and `chatAdvancedFileAnalysisEnabled`, which `desktopHome` replaces. On devices where these keys keep both Chat and Cowork off, removing them turns both on unless `desktopHome` is `off`.
- `sessionRetentionHold`, labeled Suspend session deletion, is ignored. Retention periods then permanently delete the idle sessions that the hold had kept.

Keeping the held sessions takes two steps in a fixed order. First, set all three retention periods to 3650 days wherever they are set, including each per-group policy that sets one of them. Second, remove `sessionRetentionHold`, but only once devices have received the new periods.